Because success on Claude Models on Google Cloud (Google managed) or Amazon Bedrock doesn't tell you whether an end-customer identifier belongs to you, your own code has to control what it sends and from where. Each user profile ID should refer to a user profile that you created, and the request carrying it should originate from a Google Cloud project or AWS account that you linked to your Anthropic organization.